A meal-planning chat adds the current pantry list to each outgoing user message just before calling the Claude API. Its database saves only what the person typed. On the next turn, the history is rebuilt from the database, and the pantry list is missing from the earlier message.

On models with preserved thinking, such as Claude Sonnet 5.6, that mismatch matters. Claude's thinking was produced after a message that included the pantry list, and the next request now sends something different before the same thinking. Changing an earlier message can make that thinking invalid, so the request fails the prefix check and can get a 400 error.

Any context that application code adds to a message has to be stored with that message. The app should save the message as it was actually sent, pantry list included, and replay that stored version on later requests.